The tres-asset-balance-validation skill in the TRES Finance plugin for Claude Code requires that matching of regular assets between TRES and DeBank be chain-aware. DeBank's `all_token_list` endpoint returns a `chain` field for each token, with values such as `"eth"`, `"arb"` and `"bsc"`. A TRES balance is tied to a specific platform through the wallet's `platforms` array or the balance's context. The skill always prefers a per-chain match before falling back to cross-chain aggregation.